**Configure access** is the action a Google Admin console administrator uses after someone has requested the Claude Console app of Claude Models on Google Cloud (Anthropic managed). Click **Apps pending review**, point to the app, and click **Configure access**. Its counterpart, **Change access**, serves an app already shown under **Configured apps**: point to the app and click it. Neither route involves searching by client ID, and both lead on to the usual **Scope** and **Access to Google data** choices.